**Quillit and the Workload of Qualitative Market Research**

Qualitative market researchers try to understand the "why's" in business and consumer behavior. Their work moves through five stages: pre-research, respondent recruitment, data collection, analysis and reporting. According to Anthropic's case study on Quillit, much of this work is immensely time-consuming. Researchers conduct in-depth interviews and focus groups, transcribe them, analyze the data and then report on it. The case study names a risk besides lost time: critical insights can get buried in transcripts and notes.

Quillit is a product developed by Civicom for these researchers. It uses Claude, through the Claude Platform, to streamline the qualitative research process. Anthropic's case study classifies Quillit as a small company in the professional services industry, located in North America.

The product's aim covered the whole workflow, from pre-research through reporting. Quillit set out to streamline all five stages while maintaining high standards of data privacy and security.

Jason Deniega, Product Manager at Quillit, described the goal this way: "Our vision is to simplify and accelerate research: to eliminate the time-consuming parts, so our clients can focus on finding nuances in their data." His statement divides the work in two. The time-consuming parts are what Quillit intends to remove, and finding nuances in the data is what remains with the client.